**Code review: a change plan for the dispatcher's address in self-hosted Claude Managed Agents**

Context: a Kubernetes deployment is upgrading from 0.16.0. The dispatcher, the component that manages sandboxes, has an `ANTHROPIC_BASE_URL` that answers with a redirect. The submitted plan reads:

```text
1. Edit ANTHROPIC_BASE_URL in the new release's sandbox values file
2. Apply it while everything keeps running
3. Scale cma-dispatcher to 1
```

**On the goal.** The change is needed. The new dispatcher doesn't follow redirects, so the variable has to hold the server's final address.

**Line 2, blocking.** A running dispatcher can delete sessions' files when its proxy or `ANTHROPIC_BASE_URL` changes. Begin with the "Stop running work" procedure and follow it through step 3, which stops the dispatcher and its sandboxes. The servers stay up.

**Missing step.** Nothing tests the new address. Once it is set up, read a session through it, and go no further until that request returns `200`.

**Line 1.** Most upgrade settings belong only in the new release's files, but this case is an exception. Add the dispatcher settings to the sandbox values files of both releases. Apply them with the chart of the release that is running, and resolve any `.spec.replicas` conflict.

**Line 3.** Wait until the settings have applied, then start the dispatcher in every environment. Only the namespace varies between runs:

```bash
kubectl -n cma scale deployment cma-dispatcher --replicas=1
```

**Add a final line.** Your own workers and your clients were stopped as part of the procedure. Start them again after the dispatchers.